**Worked example: budgeting a Binder Gauntlet batch**

Suppose a researcher plans a first miniprotein binder campaign with Binder Gauntlet, from Anthropic's `anthropics/life-sciences` repository, and wants to know where the time goes for a batch of 100 candidates.

The step catalogue (`steps.md`) gives only orders of magnitude. They assume about thirty designs selected from a few hundred candidates, 50–120 residues long, a single target domain, and one data-centre GPU with at least 40 GB of memory.

*Batch size.* One hundred falls inside the recommended unit of 50–200. Each tool runs once over the batch and never once per candidate, because loading a model costs more time than scoring one additional complex. On a cluster, each job pays for scheduling and image start-up as well.

*Backbone generation (step 1).* Writing one binder–target model per candidate into `backbones/<batch>/` typically takes minutes to tens of minutes, and fits well inside a 40 GB card at these sizes.

*Complex re-prediction (step 3).* Refolding costs on the order of 10–60 seconds per complex per seed, which makes it the dominant step. One predictor and one seed over 100 complexes comes to 1,000–6,000 seconds, about 17 to 100 minutes. Three predictors with five seeds each, an illustrative choice, would mean 1,500 predictions, or roughly 4 to 25 hours. The catalogue therefore advises a cheap first screen with one fast predictor, one seed and the whole batch, saving further seeds and slower predictors for the survivors.

*Scoring (step 4).* This CPU step typically takes minutes and produces `scores/<batch>.csv`, one row per candidate per predictor, which is merged into `designs.csv`.

These figures vary with tool, build, GPU and lengths, so the researcher should time a small first batch and replace them with measured numbers.